**Changing a User's role in a Workspace through the Claude API**

When someone in a Workspace needs a different role, for example a move from `workspace_user` to `workspace_developer`, the change can be made over HTTP. One request carrying the Workspace ID, the User ID and the desired role does it. The Claude API method for this job sits among the organization endpoints, is in beta, and is named Update Workspace Member.